**Keeping failed connections from looking like timeouts**

A connection can fail without ever timing out, and Anthropic PBC modified code so that the Anthropic SDK for Python's aiohttp-backed transport does not report such a failure as a timeout. The edit was made in the SDK's vendored (copied-in) httpx-aiohttp library, in the file `transport.py`. It touches two entries of the table that maps aiohttp exceptions to httpx exceptions, which is named `AIOHTTP_EXC_MAP`.